# Support reply: Claude Opus 4.5 with a thinking budget on an AWS account

**The customer wrote:** "Our Messages API requests go through Amazon Bedrock and send `thinking.type: "enabled"` with `budget_tokens`. We use Claude Haiku 4.5 today. Can we swap in Claude Opus 4.5?"

**Our reply:**

That depends on which AWS offering carries your traffic. The setting you describe is extended thinking, a legacy feature in which each request gives Claude a token budget to reason against before it answers. AWS customers can reach Claude through three offerings, and their model lists for this feature are not identical.

* Amazon Bedrock (bedrock-runtime) lists Claude Opus 4.5 as available.
* Claude Platform on AWS also lists Claude Opus 4.5 as available.
* The other Amazon Bedrock offering, the one without the bedrock-runtime label, lists Claude Haiku 4.5 and nothing else.

If you are on that last offering, Claude Opus 4.5 with a budget means using one of the first two. Your offering ties with Microsoft Foundry hosted on Azure for the narrowest support: neither lists Claude Opus 4.5, Claude Opus 4.6, Claude Sonnet 4.6 or Claude Mythos Preview for extended thinking.

Changing offerings will not change a model's status. Wherever Claude Opus 4.5 and Claude Haiku 4.5 are listed, the feature is marked available, and wherever Claude Opus 4.6 and Claude Sonnet 4.6 are listed, it is marked deprecated. Only the set of listed models varies.

Your existing Claude Haiku 4.5 requests are covered on all three AWS offerings. That model is the single one listed for extended thinking on every platform, including the Claude API, Google Cloud and Microsoft Foundry.

One caution for later upgrades: extended thinking is deprecated in favor of adaptive thinking, and Claude 4.7 and later models return a 400 error for requests that use it.